**After creating a capped Claude Managed Agents session in Python, I'd like to log the limit it was given. Is it on the response object?**

Yes, the returned session carries it at `session.budget.max_list_cost.amount`. Pass `budget` to `client.beta.sessions.create` together with `agent` and `environment_id`, then read the value back:

```python
session = client.beta.sessions.create(
    agent=agent.id,
    environment_id=environment.id,
    budget={
        "type": "limit",
        "max_list_cost": {"amount": "125", "currency": "USD"},
    },
)
print(session.id, session.budget.max_list_cost.amount)  # sesn_01... 125
```

The logged `125` is in US cents and means $1.25, so label it accordingly. Claude Managed Agents is in beta, and a budget can be attached only at creation. On Amazon Bedrock, most session samples need changes, so check the Bedrock guide first.